**Only 100 users came back from the analytics call. How do I get the rest?**

One hundred is the default page size for List User Activity in the Claude API (`GET /v1/organizations/analytics/users`, beta, Claude Enterprise, `read:analytics` key). Set `limit` to anything from 1 to 1000 to change how many results each page holds. To fetch the following page, take the `next_page` value from the response and send it as `page`.

```
GET /v1/organizations/analytics/users?date=2026-03-02&limit=1000&page={next_page}
```

The cursor is opaque, so pass it back as you received it; it isn't a page number. Responses that use `group_by[]` paginate through `next_page` in the same way as ungrouped ones.